**Q: The Listen Labs plugin for Claude has just three tools, right? List studies, get responses, get analysis?**

No, it has five. The Claude marketplace listing for the Listen Labs plugin names these tools:

- `list_studies`
- `get_study_responses`
- `get_response`
- `get_study_analysis`
- `search_across_studies`

Your three line up with `list_studies`, `get_study_responses` and `get_study_analysis`. The two you left out are `get_response` and `search_across_studies`. It is easy to fold `get_response` into `get_study_responses` because both names mention responses, but the Listen Labs plugin lists them as separate tools.